**Will renaming my connector break the link on our website?**

*We link to our Claude directory page from our docs. Marketing wants a new product name, and ideally a matching URL.*

The link will keep working, but you can't get a matching URL. A connector's slug, the identifier at the end of its address, is fixed after publication and determines the permanent listing URL:

```text
https://claude.ai/directory/connectors/SLUG
```

Display names can be changed via the dashboard, so the new product name can appear on the listing while the slug stays as it was. Because the address is permanent, you can share it from your own documentation or from a **Connect to Claude** button to send users directly to the listing.